A chief operating officer at a life sciences firm sees the same pattern each week. One group solves an AI problem and nobody else hears of it, stuck users have no one to call, and promising ideas go untested.

The recommendation in Anthropic's Enterprise AI Transformation Guide for Life Sciences is to establish centers of excellence. The guide defines them as specialized teams dedicated to sustaining and expanding AI capability, and it counts them among the requirements for moving from successful pilots to organization-wide adoption.

It assigns these teams three jobs, which line up with the officer's complaints. They develop best practices across functions. They provide technical support and troubleshooting. They also systematically test new use cases. A charter for such a team can start from those three responsibilities.